**How a member's connector request appears in the Activity Feed**

When someone in a Claude Enterprise organization uses claude.ai to ask for a connector, the Activity Feed of the Compliance API logs the moment. The entry tells you who asked, since that member is listed as the actor, but not which connector they wanted. To pick out these entries, match a `request_type` of `enable_connector` on the activity named `admin_request_created`.